A script, in a Claude Managed Agents session with async tools (beta), is short code that the agent writes to call its tools. The script does the waiting for a tool's result, so the conversation goes on while the tool runs. When the tool finishes, its result goes to the script that made the call, and the agent then reads the script's output.